**Logging what was retired**

Hannah, an operations analyst, keeps a spreadsheet of retired Claude API environments and types in each name and date by hand after an engineer tells her about it. She would like the cleanup script to fill in the rows.

The beta Archive Environment endpoint, `POST /v1/environments/{environment_id}/archive`, returns a `BetaEnvironment` object, the resource describing the environment. Its example 200 response has these top-level fields:

```json
{
  "id": "env_011CZkZ9X2dpNyB7HsEFoRfW",
  "archived_at": null,
  "created_at": "2026-03-15T10:00:00Z",
  "description": "Python environment with data-analysis packages.",
  "metadata": {},
  "name": "python-data-analysis",
  "type": "environment",
  "updated_at": "2026-03-15T10:00:00Z",
  "scope": "organization"
}
```

A tenth field, `config`, is left out of this excerpt; in the example it holds networking and package settings. The script can copy `id`, `name`, `description`, `scope`, `created_at` and `updated_at` straight into Hannah's columns. The example shows `archived_at` as `null`, so the script should tolerate a null value there.